A live HTTPS URL is where a described app ends up when Claude handles the writing, building, and deployment through one of its marketplace plugins. Users whose code sits in their own GitHub or GitLab repository can have Claude build the app from that repository instead. Both routes are capabilities that the listing for the Control Plane plugin claims.